While reading a teammate's diff, Diego notices a gray note from Claude attached to a few lines. It doesn't match any of Claude's inline comments, and he wants to know what it is and what the color means.

He is looking at an annotation from Code Review, Claude's managed service for reviewing GitHub pull requests. When a finding has a line but wasn't posted as an inline comment, it shows up as an annotation in the pull request's **Files changed** tab, on the lines concerned. The color gives the severity. Red marks Important findings, which are bugs that should be fixed before merging. Yellow marks nits, which are minor issues worth fixing. Gray marks pre-existing bugs. Diego's gray note therefore describes a bug that was in the codebase before his teammate's pull request.